**When a stopped cloud job keeps going**

A job you stopped from a claude.ai chat or a Claude Code cloud session can still run to completion, because the MCP (Model Context Protocol) server may finish the work anyway. This holds for both ways of stopping an MCP task, a tool call the server runs as a long job: telling Claude in the conversation that launched it, or hovering over the tool call in a claude.ai chat on a computer and selecting **Stop** if it appears. Ask Claude for the task's state next, then try the server's other tools or the underlying service to cancel it.